**Q: Which tools in the WeWeb plugin for Claude deal with tables and data?**

The WeWeb plugin, listed in the Claude marketplace for building WeWeb projects using Claude, includes these table and data tools:

- `addRowToWeWebTable`
- `addWeWebTableColumn`
- `addWeWebTableConstraint`
- `createTableView`
- `createTableIntegration`
- `createTableViewIntegration`

Going by their names, the first three add to a WeWeb table: a row, a column and a constraint, respectively. The other three create something: a table view, a table integration and a table view integration. Note the naming when searching the list, since the three "add" tools carry `WeWebTable` in their names and the three "create" tools do not.